**How to shorten task completion latency in a commerce agent**

These steps follow Anthropic's guide to effective commerce agents (September 2, 2026). The quantity to reduce is task completion latency: for each model turn, take the time to last token plus tool processing, and add up the turns. Fewer turns, faster tools and faster tokens all lower it, but they sometimes pull against each other, so judge every change by the total.

1. **Load likely context first.** When a shopper opens the assistant from a product page, or a merchant from a campaign dashboard, put that page's data in the session context. The conversation is probably about it, and an answer from context needs no extra turn.
2. **Run independent tools in parallel.** Prompt the model to call many tools within one turn, for instance when searching several products or querying many policy docs. Return the results in a single user message as an array of tool results.
3. **Move stitched-together logic upstream.** If an availability tool calls catalog, inventory and fulfillment services and then applies substitution rules and pickup eligibility itself, it carries too much domain knowledge and is hard to keep correct when rules change. Build one backend endpoint that answers the question and have the tool call it. Real fan-out is different: "get today's snapshot" reads sales, inventory and campaign status in independent calls.
4. **Dispatch tools eagerly.** Have the harness, the code that runs the agent loop, execute each call as its arguments finish streaming, while the model is still producing other parallel tools or content blocks. The Claude Agent SDK does so by default. The authors saw multi-second gaps fall to a few hundred milliseconds. Prompt the model to emit its slowest call first for the largest gain.
5. **Sweep for faster tokens.** Pick the model and its configuration by sweeping your eval suite.